**Message event fields on the Managed Agents primary thread**

On the primary thread of a Claude Managed Agents session (beta), meaning the session-level event stream, `agent.thread_message_received` carries a report or question that a subagent sent to the primary thread's agent. It includes `from_session_thread_id`, `from_agent_name` and `content`. Its counterpart, `agent.thread_message_sent`, carries a task or follow-up message from the primary thread's agent to a subagent. That event includes `to_session_thread_id`, `to_agent_name` and `content`.